**What to assess before approving an MCP server**

Code access, data transmission and third-party dependencies are the three areas that a standardized rubric should cover when an organization vets a Model Context Protocol (MCP) server for use with Claude Code. Reviewers should also examine how the server handles data, how secure its API is, what access controls it has and what the vendor's security posture looks like. Anthropic advises completing this thorough assessment ahead of any approval, and its guide "Scaling agentic coding across your organization" calls it a security-first evaluation process.